Only one item on the setup checklist for Claude in Amazon Bedrock (`bedrock-mantle`) is mandatory. A developer planning to call, say, Claude Sonnet 5 and Claude Haiku 4.5 needs an AWS account with Amazon Bedrock model access turned on for both. The second item is a tool for managing credentials, and it may be left out: an installed and configured AWS CLI.